Maren runs research at a small investment firm and already does much of her drafting in Claude. Most of the companies she covers are privately held, and she wants to know whether a provider of information on such companies can be used from Claude.

CB Insights has a listing in the Claude plugin marketplace, at claude.com/marketplace/plugins/cb-insights. The tagline on that page is "Predictive intelligence on private companies," which matches the kind of company Maren studies. The listing addresses people whose work involves private companies and describes Claude working as a private markets research agent.

To get it, Maren goes to that marketplace address and selects "Add to Claude," a link that opens in a new tab. The same page names the plugin's tools, among them get_company_profile and company_advanced_search, so she can review them before adding it.